**Glossary: The Six Events an Application Sends in Claude Managed Agents**

Input to a Managed Agents session takes the form of events, objects identified by a `type` field. They are posted to `POST /v1/sessions/{id}/events`; Python SDK code passes a list of them to `client.beta.sessions.events.send(session.id, events=[...])`. Six types can be sent, listed here alphabetically.

**`system.message`**: Privileged system-level context appended to the session for this turn and all turns after it. It is available only on certain primary models; Claude Opus 4.8 supports it, for example, and Claude Sonnet 5 does not.

**`user.custom_tool_result`**: The answer to a custom tool call. The application uses it to hand the call's result to the session.

**`user.define_outcome`**: The start of a rubric-graded iterate loop, in which work is iterated on and graded against a rubric.

**`user.interrupt`**: A signal that interrupts the agent while it is running.

**`user.message`**: A message from the user, the ordinary conversational input.

**`user.tool_confirmation`**: An approval or denial of a tool call that has paused for approval. Two conditions produce such a pause: `always_ask`, and `auto` in the case where the server reached no determination.

Two pairs are easy to mix up. `user.tool_confirmation` and `user.custom_tool_result` both concern tools, but the first decides whether a paused call may proceed and the second delivers what a custom tool returned. `user.message` and `user.define_outcome` differ too: the first sends a user message, while the second sets a rubric-graded loop in motion. Five of the six names begin with `user.`, and `system.message` is the only one with the `system.` prefix.